Three runtime dependencies and four development dependencies are what a minimal remote MCP server in TypeScript needs, according to Anthropic's mcp-server-dev plugin. After `npm init -y`, the runtime set is added with `npm install @modelcontextprotocol/sdk zod express`, and the development set with `npm install -D typescript @types/express @types/node tsx`. The server itself is then written in the file `src/server.ts`. This setup comes from the remote streamable-HTTP scaffold of the `build-mcp-server` skill.